Anika wrote a report-finding tool directly inside her Python application, and it returns links to files. Her interface displays file links from a vendor's external MCP (Model Context Protocol) server without trouble, yet links from her own tool never reach the same panel.

The panel reads the `resourceLinks` key of `UserMessage.tool_use_result` in the Python Agent SDK. That key appears for tools on external MCP servers whose results contain `resource_link` blocks, on Python Agent SDK 0.2.150 or later with Claude Code v2.1.257 or later.

A tool defined in-process with the SDK's `tool()` never produces the key. The SDK flattens the tool's `resource_link` blocks to text before the CLI sees the result, so the CLI has no link blocks to collect. Anika's missing links are therefore expected behavior, and her panel code should treat `resourceLinks` as available only for external MCP server tools.